Rafael, a mobile developer, runs Claude Code in permissive modes to move quickly, but he wants a confirmation before anything is pushed to the remote.

The setting he needs is `permissions.ask`, an array of permission rule strings accepted in any settings file:

```json
{
  "permissions": {
    "ask": ["Bash(git push *)"]
  }
}
```

Matching tool uses prompt for confirmation even in permission modes that would otherwise approve them, such as `acceptEdits` or `bypassPermissions`. In `dontAsk` mode no prompt appears, and Claude Code denies the matching use.

The prompt isn't guaranteed. A `PermissionRequest` hook or a mod can allow a matching tool use, which then runs without Rafael's approval. With sandbox auto-allow, sandboxed commands can also skip an ask rule written as bare `Bash`.